**Suppose I make a typo in a password while adding it to a Claude Tag Bundle. Where would I find out?**

You'd find out when Claude uses it, not when you add it. The Claude Tag API (beta, Claude Enterprise organizations only) doesn't try a new credential's secret against the outside service, so a successful response doesn't tell you whether the service accepts the password.

Run the test yourself in Slack. Wait about a minute after adding the credential, go to a channel where the Bundle is attached, and ask Claude to use the service. That request exercises the secret against the real service, which the create step never does.